**Any security concerns with putting trace context in MCP `_meta`?**

*I'm doing a review before we turn on OpenTelemetry propagation between our MCP client and server. Does the proposal flag anything?*

It flags one thing. SEP-414, the Final Model Context Protocol (MCP) proposal created on 2025-04-25 that documents OpenTelemetry trace context propagation, notes that trace context carried in the `_meta` field may include correlation IDs. Its advice is that implementations should follow existing data-handling guidance appropriate to their environment. For your review, treat the `traceparent`, `tracestate` and `baggage` values in `_meta` as data that may hold correlation IDs, and apply the handling guidance that already governs your environment.